An escape-room designer built a tool that checks whether a chain of puzzles can be solved in order. He dictated his own routine into the prompt for Claude Sonnet 4.6: list the locks, list the clues, match them, count the leftovers. The tool follows the routine but misses shortcuts that players find in minutes.

The routine itself may be the limit. For current Claude models, including Claude Sonnet 4.6, a short general prompt such as "think thoroughly" often produces better reasoning than a hand-written step-by-step plan, because Claude's reasoning frequently exceeds what a person would prescribe.

He can keep the room description and the goal, delete the four steps, and write "think thoroughly" in their place. Because omitting `thinking` leaves it off on Claude Sonnet 4.6, the Claude API request also sets `thinking: {type: "adaptive"}`, which lets Claude determine how much to reason.